Giving Claude Opus 5.6 a lookup's output to reason about, which is what interleaved thinking allows, takes three messages on the Messages API. Message one is the user's question. Message two has the assistant role and holds the call, plus any thinking blocks the response contained. Message three has the user role and carries the output. The key blocks in Python are:

```python
# in the assistant message
{"type": "tool_use", "id": tool_use_id, "name": "get_record", "input": {"id": "MUG-7"}}

# in the final user message
{"type": "tool_result", "tool_use_id": tool_use_id, "content": "..."}
```

The `id` of `tool_use` and the `tool_use_id` of `tool_result` hold the same value.